The Parameter Fixation Strategy of the scientific-problem-selection skill in Anthropic's Bio-Research plugin examines a proposal to make an engineered T cell produce GLP-1 (glucagon-like peptide-1). If the engineered T cell is the fixed parameter and the application is allowed to float, the skill points to local-acting peptides, namely cytokines, chemokines and growth factors, for oncology, autoimmunity or regeneration. It judges GLP-1 suboptimal because it doesn't leverage the T cell's natural capabilities. According to the skill, this framing best suits a trainee in an immunology or cell engineering lab.